**Everything that depends on the deployment's identity provider in Keycloak**

When Keycloak accepts workload authorization grants from a self-hosted Claude Managed Agents deployment, the deployment is registered as an identity provider, and later realm settings refer back to it. That explains the order of the work.

The provider comes first. Its type is **JWT Authorization Grant**, and it takes the deployment's issuer URL. The administrator switches **Use JWKS URL** off and pastes the deployment's key set into **Validating public key**.

The deployment's client refers to the provider in two places. It lists the provider as allowed, and on the **Advanced** tab it maps the provider to the realm's issuer URL through a **Custom audience mapping**, for instance `https://keycloak.example.com/realms/tickets`. The rest of the client is narrow by design: **Client authentication** is on, **JWT Authorization Grant** is the sole flow, and **Signed JWT** is selected under **Credentials**. The issuer URL that identifies the provider must not be reused as the client's ID. The client also needs the same key set, which is imported on its **Keys** tab as a **JSON Web Key Set**. Pasting the keys into the provider does not replace that import.

A client policy is the next reference. Its `identity-provider-alias` condition lists the provider, and the policy applies a client profile. Inside the profile, a `jwt-claim-enforcer` executor limits the `platform` claim to `managed_agents`. Since only grants carry `platform`, requiring it stands in for the `typ` check that Keycloak doesn't perform.

When the deployment gets a new key set, both copies are replaced at once. The administrator then clicks **Save** on the client's **Settings** tab, or a removed key can keep working.